**Same edit, a 400 on one model and silence on another**

One harness can truncate history and see a 400 from Claude Fable 5.2 while a different Claude model with preserved thinking returns normally with every thinking block kept. Claude Fable 5.2, Claude Mythos 5.2 and the 5.6 models apply the check without being asked, as does Claude Mythos 5.1 on the Claude API, Vertex and Foundry; sending only the check's header does not avoid their 400. Elsewhere, a request with neither `drop_block` nor `error` set can pass untouched. The difference is default enforcement.